`assertion.auth` belongs to the `oauth_exchange` credential supplier, which a self-hosted Claude Managed Agents server uses to get short-lived tokens for a model gateway. The setting controls how the server authenticates to the HTTP callback that you build to issue signed assertions. With `type: mtls`, the server uses a client certificate, located by `cert_file` and `key_file`:

```yaml
auth: { type: mtls, cert_file: /etc/callback/client.pem, key_file: /etc/callback/client.key }
```

With `type: bearer_file`, it uses a bearer token read from the file that `token_file` names:

```yaml
auth: { type: bearer_file, token_file: /etc/callback/token }
```